**As far as I can tell, Anthropic's PDF Viewer plugin runs locally and I don't need to set up an API key. Have I got that right?**

You have. The PDF Viewer plugin in the anthropics/knowledge-work-plugins repository works through a local MCP server, the package `@modelcontextprotocol/server-pdf`, which runs on your own machine via `npx`. It requires no API keys and no remote services. You also don't have to launch the server yourself, because the PDF server starts automatically when the plugin loads. Node.js 18 or later is required, and internet access is needed if you open remote PDFs such as arXiv papers.